Every call to Claude in Dmitri's backend passes through a wrapper function he wrote to run shared logic and print debug lines. New teammates forget the wrapper and call the client directly, so the shared logic gets skipped.

The Anthropic TypeScript SDK has a built-in place for this kind of code: client middleware. Support for middleware arrived in the SDK's client in version 0.101.0, released on 2026-06-05. Four days later, version 0.103.0 (2026-06-09) added `ctx.logger` for middleware, which gives middleware code a logger to use.

The two version numbers matter separately. Middleware alone requires 0.101.0 or later, while middleware that uses `ctx.logger` requires 0.103.0 or later. Since Dmitri wants both the shared logic and the logging, 0.103.0 is the minimum version for his project.